Arjun's parser crashes on its first run. He is a student writing a command-line tool that prints skills from the Claude API, and he assumed that the reply would be a bare array he could loop over.

The response of the List Skills endpoint, `GET /v1/skills`, is an object with two fields:

- `data` is an array of Skill objects, the list of skills.
- `next_page` is a string or `null`. As a string, it is the token for fetching the next page of results. As `null`, it means that no more results are available.

Arjun's tool should loop over `data`, then read `next_page`. If it holds a string, the tool passes that value to the `page` query parameter of the next request and repeats. His type for `next_page` has to allow `null`, since that value is the signal to stop.